Rosa, who leads a mobile app team, has cloned the daily-brief quickstart from the anthropics/claude-quickstarts repository. It is a Claude Managed Agents project that reads Slack channels and GitHub pull requests and posts one short brief each weekday morning. She wants the brief to arrive an hour earlier and to change one step the agent follows, and she is unsure which file to open.

The two changes live in two files. `agents/daily-brief/agent.md` describes the agent: its frontmatter, the header block at the top of the file, holds the model and tools, and its body is the run steps. `agents/daily-brief/deployment.md` describes the scheduled deployment: the schedule, time zone, budget, vault and memory stores, with the first message as its body. Rosa edits the schedule in `deployment.md` and the run step in the body of `agent.md`.